`sandbox.enabled` is the Boolean that turns on sandboxing for Bash commands in Claude Code, and its default is `false`. Any settings file can hold it, although project and local settings are subject to limits. Choosing a mode in the `/sandbox` panel writes the key to `.claude/settings.local.json`, which covers the current project. For every project, put this in `~/.claude/settings.json`:

```json
{
  "sandbox": {
    "enabled": true
  }
}
```